**Tenant isolation broke on a shared build box, and I can't see how**

*Each job on our runner gets a customer's OAuth access token through `ANTHROPIC_AUTH_TOKEN` (Claude Platform Linked billing). A teammate also left `ANTHROPIC_API_KEY` in the image. Does that matter?*

It matters. In Linked billing, part of the Claude Platform OAuth beta, a customer's access token can bill only that customer, but only if the token is what gets sent. With `ANTHROPIC_API_KEY` set in the same process, two kinds of client send the key in place of the token: the `ant` CLI, and any Anthropic SDK client that reads the token from `ANTHROPIC_AUTH_TOKEN`. The Claude API authenticates such a request with the key, so it isn't limited to that customer. Unset `ANTHROPIC_API_KEY` wherever a customer's token is in use.